The QuickDesign UGC video pipeline document gives cost estimates for a 3-act talking-avatar promo of about 36 seconds made with Seedance 2.0 reference-to-video (R2V). In angle-cut style, where segments use edited reference images, the job takes 3 R2V calls plus 2 image edits and costs about 1500 credits. In single-ref style, where every segment uses the same original image, it takes 3 R2V calls with no image edits and costs about 1450 credits.